A developer maintains a coding assistant built on the Claude API, and the repository has grown to hundreds of files. She suspects that something rewrites earlier turns between requests. On Claude Fable 5.1 and other models with preserved thinking, each `thinking` block's `signature` records the system prompt, tools and messages that came before it, so such an edit makes the model lose the reasoning after it or makes the request fail. She wants a starting list of places to look.

The Python script `prefix_diff.py`, part of the preserved thinking migration tooling, has a scan mode for this job. She points it at the repository:

```text
python3 shared/preserved-thinking-migration/prefix_diff.py --scan path/to/repo
```

The script prints `file:line` leads grouped by cause, such as slicing of the messages array. She opens each location and confirms it with a diff of consecutive requests or with the API's response before reporting it.